**Where in the request path do MCP and GitHub credentials get attached?**

*I'm drawing an architecture diagram for a Claude Managed Agents deployment with one MCP server and one attached GitHub repo, and I need to place the auth step.*

Place it outside the sandbox. Anthropic-side proxies add credentials after a request has left the sandbox, and your setup involves two of them.

MCP tool calls go through a proxy that fetches the credential from the vault (the Managed Agents credential store) and adds it to the outbound request.

Operations on the attached repository go through a git proxy. It takes the `authorization_token` of the `github_repository` resource and injects it into `git pull`, `git push` and GitHub REST calls.

In both cases the sandbox sends the request without ever holding the token.